Tools that you write yourself remain your client's responsibility after an agent moves from a Messages API loop to the Claude Managed Agents beta. Their declarations use JSON Schema. What changes is the trigger for running them: execution no longer happens within a request loop, and the client reacts to a session event whose type is `agent.custom_tool_use`.